# Where Claude Tag can use Federated agent access

Federated agent access is the Claude Tag feature that connects Claude to gateways, AWS roles, Google Cloud identities and authorization servers with an identity token. Whether a federated connection is usable depends on the kind of conversation, the environment and the people present.

**Conversation.** The connections work in Slack channels, where Claude acts under the organization's agent identity. A one-to-one direct message from a member who has connected a Claude account runs on that person's own claude.ai account, so federated connections aren't available in it.

**Environment.** An Anthropic-hosted environment is required. In a self-hosted environment, Claude can't use federated connections.

**Outside people.** Two kinds of channel include people from outside: one that contains a Slack guest, and a Slack Connect channel, which is shared with another company. Whether Claude answers in either is governed by the setting **How should Claude work in channels with guests**. Answering is separate from having the connection. For Claude to use a federated connection in such a channel, an admin also attaches the bundle that holds the connection, and the attachment must not be limited to certain kinds of channel. The right place to attach it varies with the channel type and the setting.

Once a connection is usable in a channel, Claude can use it on behalf of anyone it answers there, guests and the other company's staff included. The identity token carries no name for the person who asked. The channel's agent should therefore hold only the access that every person in the channel could be given. Public channels shared across workspaces need extra care: sessions in other channels can run under the same agent ID, so the grant has to suit everyone in those channels as well.